**I wrote a custom subagent for Claude Code and used its filename as the matcher in my SubagentStart hook. Nothing fires. What should the matcher be?**

Use the agent's type name, which for a custom subagent is the `name` field in its frontmatter. The filename plays no part in matching, so if the two differ, a filename matcher misses. For built-in agents the type name is simply the agent name, such as `general-purpose`, `Explore` or `Plan`. `SubagentStop` matchers take the same values as `SubagentStart`, so one name works for both events. Subagents shipped by a plugin are the exception: they match on a plugin-scoped identifier such as `my-plugin:reviewer`, not the bare frontmatter name.